`TitledSingleSelectEnumSchema` and `UntitledSingleSelectEnumSchema`, the single-select enum schemas for Model Context Protocol (MCP) elicitation forms in version 2026-07-28, declare `type: "string"`, and their optional `default` is one string. `TitledMultiSelectEnumSchema` and `UntitledMultiSelectEnumSchema`, the multi-select pair, declare `type: "array"`, and their optional `default` is an array of strings. The first field below is single-select and the second is multi-select.

```json
{ "type": "string", "enum": ["Red", "Green", "Blue"], "default": "Red" }
```

```json
{
  "type": "array",
  "items": { "type": "string", "enum": ["Red", "Green", "Blue"] },
  "default": ["Red", "Green"]
}
```